A brewery's planning app lost its connection while an agent was ordering hops through a custom tool that the brewery's own code answers. On coming back, the app read the last "waiting for you" notice, found nothing listed, and relaxed. The order never went out.

Claude Managed Agents (beta, header `managed-agents-2026-04-01`) explains this for sessions with async tools: a call can wait on the client while its thread is `running`, so the latest idle event might not list it. The app should follow the usual procedure for reconnecting without missing events, but it must not skip the calls in the history. It lists the session's threads, then lists the events of each thread from the start, and builds its set of unanswered calls from what it finds there.